**Status on `connector_requests` entries**

`GET /v1/organizations/connector_requests` and its single-entry form, `GET /v1/organizations/connector_requests/{directory_connector_id}`, report where each requested connector stands. Every entry has one of three statuses, `pending`, `approved` or `denied`, and shows who decided. These paths belong to the Connectors API, in beta for Claude Enterprise and unavailable with HIPAA readiness enabled; send `anthropic-beta: ce-connectors-2026-09-16`. For the number of waiting members that a single decision answered, look in the Activity Feed at `resolved_count` on `admin_connector_request_resolved`.